Turning a description typed in chat into a running automation workflow or website is the stated purpose of the CodeWords plugin for Claude. A user says what to automate or build, and by the account of its Claude marketplace listing, the plugin then writes the code, connects the services involved, deploys the result to the cloud, and schedules its runs. Building, deploying, and running all happen directly from conversation, the listing claims.